A head of operations wants one weekly view showing which departments have access to an AI tool, which have finished training, and which are using it. The data sits in four systems, and the engineering queue is long. Anthropic's case study of Jamf, a company that manages and secures Apple devices, describes how one team handled a similar need. Jamf's AI program team used Claude to build an interactive department scorecard. It processes data from Okta, the company's learning management system, usage reports, and Jira into a self-contained HTML dashboard. The alternative would have been an engineering ticket and an estimated two to four weeks of development. The team built it in roughly eight hours instead. At the time of the case study, all 16 department leaders at Jamf reviewed the scorecard weekly.